**Q: With cross-matter context switched on globally in the regulatory-legal plugin, I believe a single matter's file can still record whether cross-matter reading is permissible for it. Am I right?**

You are. The `matter.md` template in the matter-workspace skill of the regulatory-legal plugin (anthropics/claude-for-legal) ends with a Notes on confidentiality section. A matter has one of three confidentiality levels: standard, heightened or clean-team. For a heightened or clean-team matter, this section records why it has that level, who may see the matter files, and whether cross-matter context, meaning reading across matter folders, is permissible even when the setting is globally on. The template's placeholder reads:

```markdown
## Notes on confidentiality

[If heightened or clean-team, describe why. Who may see matter files. Whether cross-matter context is permissible even if globally on.]
```